A freelance web developer asked for a seat at Anthropic's developer day in London. It is late March, he has heard nothing, and a friend who missed the window asks him whether she can still put her name in.

In-person places at Code with Claude, Anthropic's series of developer events, were allocated by application because space was limited. After applications closed, Anthropic said that accepted attendees would be notified by email in early April. Silence in late March therefore told the developer nothing about his result, and the place to watch was his inbox in early April. His friend could no longer apply for a seat once applications had closed. Anthropic did invite people to register for the Code with Claude livestream, which covered the London event on May 19.